Three checks apply to a C# project calling Claude on the `bedrock-runtime` endpoint of Amazon Bedrock. Is the region supplied through the `AWS_REGION` environment variable, given that this SDK version cannot use the one in the AWS configuration file? Is any referenced `Anthropic` package under version 13? If Anthropic's example for listing models will be run, has `dotnet add package AWSSDK.Bedrock` been done? The SDK version behind the first two checks is `Anthropic.Bedrock` 0.14.1:

```bash
dotnet add package Anthropic.Bedrock --version 0.14.1
```